To rent stage lighting to touring bands, a shop's assistant must pick among stock, power-draw and delivery functions. Its developer makes one request asking Claude to reason about the plan and a separate one with the functions attached, on the assumption that the two can't be combined.

They can. The Claude API accepts `thinking` and `tools` in the same request, so Claude reasons through tool selection and through the results. On Claude Opus 5.6, that means sending `thinking={"type": "adaptive"}` next to `tools` in Python.

Two limitations apply:

1. `tool_choice` is restricted. Manual extended thinking (`thinking: {"type": "enabled"}`) supports only `{"type": "auto"}`, the default, and `{"type": "none"}`. Adaptive thinking accepts forced tool use except on the models listed under "Forcing tool use", and a forced call skips thinking.
2. The `thinking` blocks of the last assistant message must be passed back during tool use. Resending the response's whole `content` array does that.